Claude's ability to research and structure comparisons in the Claude app is not limited to travel. It applies to any decision in which a person is weighing multiple options, including destinations, products, investments and job offers. The pattern is the one used for comparing vacation spots: the user describes the options being compared, and Claude researches them and returns the findings in a structured form such as a spreadsheet.